The pathway decision in Anthropic's clinical-trial-protocol skill (Step 2B.2, in the anthropics/healthcare repository) sends a drug or biologic to one of four FDA research tracks. A generic of an approved drug goes to the ANDA (abbreviated new drug application) track. A modified approved product, meaning one with a new dose, route, indication or formulation, goes to the 505(b)(2) track. A new chemical entity goes to the NDA (new drug application) track, and a biologic goes to the BLA (biologics license application) track.